Someone inspecting the requests that arrive at an OTLP/HTTP endpoint can look at the user agent to see what the Claude API's span deliveries carry. When an organization adds that endpoint as a telemetry destination, the API sends OpenTelemetry spans to it, and the user agent value is the same on each request. The full header reads `User-Agent: Claude-Platform`.